# Worked example: six changes to a cached Claude agent request

An agent built on the Claude Messages API uses prompt caching, which stores a reusable prompt prefix in the order `tools` → `system` → `messages`. A change invalidates its own level and all levels after it. Suppose all three levels are cached, and consider each change below separately.

1. **A tool's description is reworded.** Tools come first, so all three caches are invalidated. Renaming a tool or altering its parameters does the same.

2. **Web search is enabled.** This modifies the system prompt. Tools stay cached, and system and messages do not. Toggling citations, or moving between `speed: "fast"` and standard speed, produces the same pattern.

3. **`tool_choice` gets a new value.** Despite its name, the parameter leaves the tools cache valid. The system cache also holds, and only message blocks are invalidated.

4. **A screenshot is added.** Adding or removing an image anywhere in the prompt invalidates the messages cache and spares tools and system.

5. **`output_config.effort` changes.** Message blocks can be invalidated, and on some models tools and system too. Writing the model's default value explicitly is equivalent to omitting it and invalidates nothing. On models that support per-message effort, carrying the change in a `role: "system"` message inside `messages` leaves the cached prefix intact.

6. **The API drops a thinking block.** A thinking block holds Claude's earlier reasoning. If one is not preserved on this request and is dropped, the prefix changes from that position onward, which affects messages only. Blocks that the receiving model can read cause no loss when returned unchanged.